Jonas plans to try out error lookups with a single pilot squad at his retail company before the other teams see the feature. His plan is to save the Sentry setup now and trim down who gets it later in the afternoon.

That order is backwards for Claude Tag. The first credential you add for a service, such as Sentry, from the **Claude's connectors** tab is on in every workspace and channel as soon as you save it. Since no Sentry credential exists there yet, clicking **Connect** would switch it on everywhere at once, not only in the pilot squad's channel.

To give the connector narrower reach, Jonas needs to work out where the new connector applies before he saves it. Once that is settled, he can finish the form at **Organization settings > Claude Tag > Claude's connectors** and click **Connect**.